For a residents' association that meets through a Zoom Video SDK web app, a volunteer coder named Gunnar is adding show-of-hands voting. The chair's browser has to read each incoming vote and know who cast it.

Votes can travel on the command channel, which exchanges custom data between participants in a session. On Web, the `command-channel-message` event fires when a command is received from another participant. The Zoom plugin's example in Anthropic's knowledge-work-plugins repository documents two fields on its payload. `payload.text` is a string holding the message content, and `payload.senderId` is a number giving the sender's user ID.

```javascript
client.on('command-channel-message', (payload) => {
    const message = payload.text;
    console.log('Received:', message);
});
```

Gunnar takes the vote from `payload.text` and the voter from `payload.senderId`. The listener must be registered after `client.join()`, or it will not receive messages.